Some Claude API speedups come from request settings alone. A developer can switch to another model, decide whether that model thinks, adjust effort for a single request or a single turn, or enable fast mode to generate output more quickly. In the Claude Cookbook's latency notebook, effort is tested at `low`, `medium`, and `high`. Thinking is `adaptive` by default there, with `disabled` used for Haiku 5.5 and `between_tools` for Sonnet 5.5. Fast mode, requested with the `fast-mode-2026-02-01` beta, is limited in the notebook to Opus 5.5. The notebook's name for this lever is "Model, effort, and thinking".